**Keeping memory edits when stopping a session early**

Files that an agent has changed in a memory store directory exist only in the sandbox until the worker uploads them. To let that upload run when shutting down a per-session container early in a Claude Managed Agents (beta) self-hosted environment, avoid killing the container. Send a signal that the entrypoint maps to cancelling its `EnvironmentWorker`: cancelling the task in Python, aborting the `signal` in TypeScript, or cancelling the context in Go.